`scroll_amount` is an optional field on `BrowserScrollInput`, the input of the `scroll` tool in the Claude Messages API browser toolset. Its unit is scroll-wheel notches. The smallest allowed value is 1, the largest is 10, and the default is 3. The input below asks for five notches downward at a viewport coordinate.

```json
{
  "scroll_direction": "down",
  "target": { "type": "coordinate", "x": 500, "y": 400 },
  "scroll_amount": 5
}
```